To see the recorded changes to the memories in a memory store, a caller of Anthropic's beta API lists that store's memory versions, each of which records one change. The request uses the GET method, with the store's ID placed in the path just before `memory_versions`:

```
GET /v1/memory_stores/{memory_store_id}/memory_versions
```

Anthropic's API reference calls this operation List Memory Versions.